**Questions and answers about `allowed_hosts` in Claude Managed Agents**

`allowed_hosts` is a list of hostnames in the `networking` block of a Claude Managed Agents environment (the template that session containers are built from). It is used with the `limited` policy, which denies traffic by default.

*I listed `example.com`. Why is `www.example.com` still blocked?*
A bare hostname is an exact match and covers no subdomains. The wildcard `*.example.com` covers every subdomain but leaves out `example.com` itself. Reaching both the root and its subdomains takes two entries:

```json
{
  "networking": {
    "type": "limited",
    "allowed_hosts": ["example.com", "*.example.com"]
  }
}
```

*`web_search` and `web_fetch` run on Anthropic's servers. Does the list affect them?*
Yes, under `limited` networking it does. Fetching a URL whose host is unmatched gives the agent an error result, and searches drop any result that comes from an unmatched host.

*Can a host be opened for those two tools only, while the sandbox stays cut off from it?*
Not through this list. An entry added so that `web_fetch` or `web_search` can use a site also lets the sandbox container connect to that site.

*Do MCP servers belong in the list?*
That is one of two options. The MCP servers that an agent declares can be admitted by adding each server's domain to `allowed_hosts`, or by setting `allow_mcp_servers: true` in the same block. With neither, the call that creates a session for that agent returns a 400, and the error names the hosts that were blocked.